**No manifest step is needed before fetching**

Fetching the corpus requires no preparation, since the manifests for all five document tiers already come in the folder of the knowledge-wiki quickstart in anthropics/claude-quickstarts. A user who does want fresher manifests from EDGAR can rewrite four of them (`quickstart`, `mini`, `standard`, `full`), while the `core` manifest is always left unchanged. Order matters: the refresh belongs ahead of `fetch_data_room.py` and not after it. The optional script that performs it is `build_manifest.py`.